Delegation to subagents is not a fixed habit of Claude Fable 5.2. Its frequency follows the harness and the kind of task. Anthropic observed two contrasting results in testing. Given short tasks and a minimal subagent tool, the model seldom started a subagent. Inside an agentic coding product whose prompts encourage handing work off, it delegated readily.